A contractor joins a company, opens Claude Code on the laptop it issued, and tries his usual custom API address. It is refused, and so is his account from another organization.

The laptop carries Claude Code's HIPAA settings example (`settings-hipaa.json` from anthropics/claude-code), deployed as `managed-settings.json`. It includes the four keys from the setup page for a HIPAA-ready organization: `forceLoginMethod`, `forceLoginOrgUUID`, `allowedProviders` and `cleanupPeriodDays`. With them, Claude Code (local mode) refuses cloud providers, LLM gateways, custom base URLs and sign-ins to other organizations.

The contractor needs to sign in to the organization whose ID the administrator placed in `forceLoginOrgUUID`. That value ships as a placeholder, and until it matches, Claude Code exits at startup for every claude.ai sign-in. The key `cleanupPeriodDays` holds the retention period for local session data.